Centralized management, the Claude Enterprise feature that gives a company's parent organization an admin console at admin.claude.com, supports connecting more than one identity provider. Each provider has its own single sign-on and SCIM (directory sync) configuration. Anthropic names two uses: an acquired company can keep its existing provider, or a team can move to a new provider one domain at a time.